An engineering director at a logistics company has Claude helping with planning, building, testing and review, but each of those steps waits until somebody kicks it off. Over a weekend, nothing moves. She wants bugs to start working their way toward a fix with no engineer pressing go.

Claude Academy's AI-native SDLC playbook addresses this in Stage 6: Maintain, the one stage where Claude runs headless and autonomously to close the loop. Every earlier stage needs a person to start it. A continuously running monitoring agent could, when a bug ticket is raised, create an intent.md (a written statement of the problem) and carry it through requirements, plan, build, test and review. Between stages sits an independent confidence gate, either a deterministic check or an adversarial reviewing agent. The gate decides whether the previous stage's output continues or is escalated to a human.